**Q: I've got Claude Code telemetry flowing, but my manager only cares about what's on the project board. Is there a way to get both in one report without stitching it together by hand?**

The Claude Code ROI guide describes an approach for this. The guide is the file `claude_code_roi_full.md`, written by Kashyap Coimbatore Murali and kept in the GitHub repository `anthropics/claude-code-monitoring-guide`. Under its heading "Brownie Points: Automated Reporting", it has you ask Claude to generate reports that combine your Claude Code telemetry data with project management metrics. The project management side comes from Linear, which Claude reaches through the Linear MCP server. The telemetry side, such as cost and token figures, goes into the prompt, and Claude writes a single report covering both.